**The Claude Tag form says "personal access token", but I made a group token. Do I start over?**

*I assumed the field label means only personal tokens are allowed in the GitLab connector.*

You can keep the token you have. On the Claude Tag GitLab connector form, the field is labeled "Claude's personal access token", but it accepts project access tokens and group access tokens as well. Paste the token from GitLab into that field. It starts with `glpat-`.

A group token works when Claude only needs that single group. If you expect to give Claude access to more groups, the recommended option is a personal access token from a dedicated service account, because that one identity covers every group you add it to.